**I want a Stop button in my Agent SDK app. Do I have to kill the whole session to cut Claude off mid-answer?**

No. Call `interrupt()`, which stops the current response partway through and leaves the session open. You call it on whichever object runs the session:

- In TypeScript, that is the `Query` object returned by `query()`, with an async generator passed as `prompt`.
- In Python, that is the `ClaudeSDKClient`.

Interrupting is one of the reasons to use streaming input, the mode in which a session accepts more than one message while it runs. Wire the Stop button to `interrupt()`, and the user's next message can go to the same session.